Deepa writes proposals for an engineering consultancy that inspects bridges. On Monday her director asks two things: which public agencies in their state are taking offers for inspection work right now, and which ones asked for similar work before.

Both questions fall within the solicitation search of Civic IQ, a listing in the Claude marketplace for companies selling to US state and local government. Solicitations are the notices in which agencies invite offers, and Civic IQ covers RFPs, RFQs and bids, both open and past. Results can be filtered in five ways: by keyword, agency, state, agency type and status.

Deepa asks in plain language inside Claude, giving a keyword such as bridge inspection, naming her state and saying she wants open ones. A second request for past solicitations handles the director's other question. She needs a Civic IQ account, and the free plan includes RFP search.